A cloud call that worked through the self-hosted Agent Proxy for Claude Code can begin to fail with no change to the proxy's version. Two causes are possible: a block type you use gained more calls, or a new type appeared while your value was `all`. Both follow from where enforcement happens, which is Anthropic's check of each request. Naming the types individually fixes the set of types, though Anthropic can still add calls to a named one. The value lives in `SELF_HOSTED_AGENT_PROXY_BLOCK_DANGEROUS_CLOUD_CALLS`.